**Is choosing a Claude offering on Google Cloud a one-way door? We might change our minds, and some of our older code still uses an API key.**

It isn't one-way. You can go from Claude Models on Google Cloud (Google managed) to Claude Models on Google Cloud (Anthropic managed), or the reverse. Each destination has its own set of steps, so follow the ones for the offering you're moving to.

As for the older code: calls that send an API key to `api.anthropic.com` use neither Google Cloud offering. You can move those calls from your existing Anthropic organization to the Anthropic managed offering, which uses the same request format as the Claude API and authenticates with Google Cloud credentials.